Timeouts and size ceilings have to be left off the connection that an MCP tunnel stack in Claude Enterprise makes to Anthropic by way of your network's HTTP proxy. Exempting the tunnel client from TLS inspection doesn't lift the rule, and neither does running a proxy that inspects nothing, since it covers all forward proxies. The people who make this change are your network team, and it belongs with the other required forward proxy settings that you request from them before you continue the deployment.